Before a game studio hands its code to an outside security service, its infrastructure engineer wants to know where that code will run, whether it can reach the internet, and what record is kept.

Chainguard's Claude Marketplace listing answers under the heading "Isolation by design." Every run of its Mythos harness, which hunts for vulnerabilities in a live build of an application, happens in its own microVM sandbox, a small isolated virtual machine. That sandbox is built from source on Chainguard OS. It has no network egress, so nothing inside can send traffic out, it holds no credentials, and it has full audit logging. Chainguard also states that "Customer source code never leaves Chainguard's isolated environment." The engineer can put these points in her review as Chainguard's stated design for each run.